**Decision guide: where to put data on Claude Platform when you use CMEK**

With customer-managed encryption keys (CMEK), Claude Platform encrypts much of your stored data with your own key. Some data remains under Anthropic's key. The features that store it stay available, and you can turn some of them off in **Settings**. These questions help decide where a piece of data goes.

**Is it sensitive personal data about a user?** Keep it out of the `metadata` field of user profiles. Profile fields such as `name` and `metadata` are encrypted with Anthropic's key.

**Is it a label for an organization webhook (beta)?** The endpoint's name, description, and signing secret use your key, provided your Default Workspace uses one. The URL, the event types, and all remaining fields use Anthropic's key, so text placed in the URL is outside your key.

**Is it an OAuth token or client secret for Claude Managed Agents (beta)?** As a vault credential value, it is encrypted with Anthropic's key. It is also write-only and is never included in an API response.

**Is it a comment for Anthropic sent from the Claude Console?** Ratings and comments submitted with the **Feedback** option are under Anthropic's key. Members choose whether to send them, and this is one feature with no setting to switch it off.